Claude Enterprise includes SSO (single sign-on), domain capture, SCIM provisioning, role-based permissions, audit logs, custom data retention, the Compliance API and an option for US-only inference, according to Anthropic's page for government customers. The Claude Team plan has a shorter list: it includes SSO and domain capture but not SCIM or audit logs.